Missing header fields in Claude's **Add custom connector** dialog, in the form with Sign-in or Authentication choices, have two explanations. They may be tucked inside **Advanced**, so open it. Or **No sign-in** is selected in a dialog that also lists **API key**, a combination that hides the headers. Once visible, the place for headers sent to the MCP server is called **Request headers** for most options, and **Additional headers** for the headers beyond the key when **API key** is the chosen option.